# Decision guide: copying disputes and the infringement-triage skill

This guide concerns the infringement-triage skill in the ip-legal plugin (IP Counsel Plugin) of Anthropic's claude-for-legal GitHub repository.

**Does the situation fit the skill?** It fits if you are assessing whether someone infringes your IP, if you might be infringing theirs, if a knockoff or copycat has surfaced, or if you are deciding whether a matter is worth pursuing and how. The skill spans trademark, copyright, patent and trade secret.

**Do you need a finding?** The skill does not supply one. It returns a flag list with the factors cutting each way, and the attorney decides.

**Is the right a copyright?** The skill has Claude go through ownership, registration, access, substantial similarity and fair use. The DMCA safe harbor joins the list if it is applicable.

**Is the right a trade secret?** The factors are secrecy, reasonable measures and misappropriation, and Claude also raises flags for preemption and reverse engineering. One of the skill's own sample prompts is of this kind, a former engineer who took notes on a model architecture to a competitor.

**Are both rights in play?** That is a mixed matter. The copyright factors and the trade secret factors are run as separate analyses and are not blended.

**Is yours a private practice with no active matter?** The skill says to open a matter in that case. Its reason is that infringement triages often lead into cease-and-desist drafting or takedown routing, and the triage, the cease-and-desist and any downstream response belong in one workspace.